Someone drafting on-brand content for several campaigns needs the same brand guide and voice rules in play for each one. In Claude Cowork, a campaign can have its own subfolder, such as Spring-Launch, inside a parent folder named Content. To keep the guide and rules attached from campaign to campaign, take that parent Content folder and create a project from it.